The Installation Information requirement in the GNU GPL v3.0 concerns the methods, keys and other information needed to install and execute modified software in a User Product, and it has limits. It does not include continuing to provide support service, warranty or updates for a work that the recipient has modified or installed, or for the User Product in which that was done. Access to a network may also be denied when the modification itself materially and adversely affects the network's operation or violates the rules and protocols for communication across it. FFmpeg 7.0.2 appears under this license in the anthropics/skills third-party notices.